A flight comparison site keeps adding cleanup code because arguments like `"2"` arrive where its search function needs the number `2`. Strict tool use on the Claude API addresses this: `"strict": True`, set at the top level of the tool definition, makes Claude's input follow the tool's JSON Schema. This Python SDK request uses `claude-opus-5-6`:

```python
client = anthropic.Anthropic()
response = client.messages.create(
    model="claude-opus-5-6",
    max_tokens=1024,
    messages=[
        {
            "role": "user",
            "content": "Search for flights to Tokyo departing June 1, 2026",
        }
    ],
    tools=[
        {
            "name": "search_flights",
            "strict": True,
            "input_schema": {
                "type": "object",
                "properties": {
                    "destination": {"type": "string"},
                    "departure_date": {"type": "string", "format": "date"},
                    "passengers": {
                        "type": "integer",
                        "enum": [1, 2, 3, 4, 5, 6, 7, 8, 9, 10],
                    },
                },
                "required": ["destination", "departure_date"],
                "additionalProperties": False,
            },
        }
    ],
)
print(response)
```

When the stop reason is `tool_use`, the `input` of the `tool_use` block strictly follows this schema. It includes `destination` and `departure_date`, and `passengers`, if present, is an integer from 1 to 10.